**Q: I opened a valuation built with the dcf-model skill and the numbers are in different colors. I'm guessing blue is typed-in data and black is calculated. Did I get that right?**

Yes, and there is a third color. The dcf-model skill in Anthropic's financial-services repository sets this font convention for discounted cash flow models: blue text for all hardcoded inputs, black text for all formulas, and green text for sheet links. It tells Claude to avoid making all text black, using only fill colors with no font color changes, or mixing up which cells are blue and which are black. Any of those mistakes leaves a reader unable to distinguish inputs from formulas. The skill says auditing then becomes impossible and the model violates the requirements of the xlsx skill, which it uses for spreadsheet operations.